**Self-check: reading a Claude memory tool exchange**

The memory tool lets Claude 4 and later models keep files across conversations on the Claude API, with your application executing each request. Try these before reading the answers.

**Q1.** Put these events in order: (a) the application returns file contents, (b) the user makes a request, (c) Claude responds using memory, (d) Claude views `/memories`, (e) Claude views relevant files, (f) the application returns the directory listing.

**Q2.** What does this `input` of a `tool_use` block named `memory` ask for?

```json
{"command": "view", "path": "/memories/customer_service_guidelines.xml"}
```

**Q3.** Is this `tool_result` content answering a file view or a directory view?

```text
Here's the content of /memories/customer_service_guidelines.xml with line numbers:\n     1\t<guidelines>\n     2\t<addressing_customers>
```

**Q4.** What does the line `1.5K\t/memories/customer_service_guidelines.xml` belong to?

**Answers**

**A1.** A typical interaction runs b, d, f, e, a, c. The listing comes before any file is opened.

**A2.** It asks to read one file. The `view` command serves both purposes: with `"path": "/memories"` it checks the directory, and with a file path it reads that file.

**A3.** A file view. In Anthropic's example, the header names the file, and every following line is prefixed with its number and a tab.

**A4.** A directory listing. Each line holds a size, a tab, and a path. In the example, the listing begins "Here're the files and directories up to 2 levels deep in /memories, excluding hidden items and node_modules:".